Claude 3D Builds is a type of artifact for designing physical objects with Claude. The person describes in words what they want to make, and Claude creates a 3D model of it. That model can then be changed, tested, and exported for 3D printing. The feature is in beta and is available on the Pro, Max, and Ultra plans.